**One answer sets both the finish and the interruptions**

A developer starting an eval loop on a Claude app might expect two questions, one about when to stop and another about how often to be consulted. A single choice covers both, and the loop works autonomously until the next check-in. Typing a number such as five yields five rounds, a report and a decision on continuing. Wanting control over each change means a proposal, run, report and fresh question every round. The recommended default keeps going until gains flatten. In `/claude-api hillclimb` these are called N rounds, one round at a time, and until plateau.